**New admin here. What makes someone an "active user" in Claude's activity summaries, and where do I find seats and invites?**

For the three headline counts, active means having consumed tokens. Each daily entry (`AnalyticsSingleDayActivitySummary`) from the Claude API's `GET /v1/organizations/analytics/summaries` has `daily_active_user_count` for that day, `weekly_active_user_count` for a rolling 7-day window, and `monthly_active_user_count` for a rolling 30-day window. These are rolling windows, not calendar weeks or months.

In the same entry, `assigned_seat_count` gives the seats currently assigned to members, and `pending_invite_count` gives the invitations to join the organization that are still pending. Both are null when the request is filtered to an RBAC group. The endpoint needs a Claude Enterprise plan and a `read:analytics` key.